An IT director at an insurer wants one connection to serve the desktop app, the developers' terminals, and the finance team's Office add-in. She plans to choose Claude Platform on AWS in the Enterprise Admin Console, the Anthropic-hosted site for managing Claude Desktop 3P settings.

The connection will cover only part of that plan. Claude Platform on AWS and Claude Models on Google Cloud (Anthropic managed) both require Claude Desktop 19.9903.0 or later, so older installs need updating first. Claude Code outside Claude Desktop doesn't use these two connections, and the Claude for Microsoft 365 add-in can't connect through them.

Choosing the Google Cloud option instead wouldn't help the terminals or the add-in, because the same limits apply to both.